**`usage.iterations` under server-side fallback**

`usage.iterations` lists each attempt in a Claude Messages API response that uses server-side fallback (beta). Type `message` denotes the requested model, and `fallback_message` denotes a fallback model. Each entry also reports its model and four token counts. In this example the top-level 412 and 264 equal the answering fallback attempt's figures and are not a sum. `FALLBACK_MODEL_ID` is a placeholder.

```json
"usage": {
  "input_tokens": 412,
  "output_tokens": 264,
  "iterations": [
    {
      "type": "message",
      "model": "claude-opus-5-5",
      "input_tokens": 535,
      "output_tokens": 0,
      "cache_read_input_tokens": 0,
      "cache_creation_input_tokens": 0
    },
    {
      "type": "fallback_message",
      "model": "FALLBACK_MODEL_ID",
      "input_tokens": 412,
      "output_tokens": 264,
      "cache_read_input_tokens": 0,
      "cache_creation_input_tokens": 0
    }
  ]
}
```